**Questions to settle before creating a user profile for EFS**

With Enterprise Frontier Safeguards (EFS), a platform that answers No to the question about its end users and holds the key and bucket can run its whole application under one user profile. These questions come up before that profile exists.

*We use Claude Platform on AWS. Can we create the profile now?*
Ask your account team first. The whole-application path is for Claude Platform. On a cloud platform, Claude Platform on AWS included, the conversation with your account team comes before you create any user profiles.

*How many profiles does the path require?*
One, and it has to be approved for your whole application.

*Setup produced a new profile, but an older one is already approved for the whole application. Which one do we use?*
Stay with the older one. A user profile that already has that approval remains the one to use, even when setup creates another.

*Will the Claude Console ask about our end users?*
It might. The question can appear when you create a workspace with EFS on, or when you turn on EFS for a workspace. Note whether it appeared: if your application has no approved user profile, the way you obtain one depends on that.

*Who handles approval requests and follow-ups?*
Your Anthropic account team handles both. A company without an account team contacts the Anthropic sales team at https://claude.com/contact-sales.